**Q: A teammate told me that once the Aikido Security plugin finds a vulnerability, it keeps fixing and re-scanning with no limit until everything passes. Is that how it works in Claude Code?**

Not quite, because the loop has a limit. When the Aikido Security plugin for Claude Code finds vulnerabilities, it applies remediation guidance, meaning guidance on how to fix each problem, and then scans again. It repeats that cycle until the code is clean, up to three times. Your teammate is right that fixing and re-scanning are part of the plugin's behavior, but three repetitions is the stated maximum.